A business may rely on a tool for which Claude has no official connector yet, or it may repeat the same manual task again and again. The Small Business plugin (Pro, Max, Ultra, Team or Enterprise plans) has a skill for each case. Linking Claude to the unconnected tool is the job of `build-connector`, which draws on Zapier and the Claude connector directory. Converting the recurring manual task into a skill that runs on a schedule or by name is handled by `build-agent`.